**Questions and answers on the Twilio plugin listing**

*What is listed at claude.com/marketplace/plugins/twilio-developer-kit?*

That address holds the Claude marketplace page for the Twilio plugin. Its description opens with the sentence "Build on Twilio from Claude Code," which identifies both the platform being built on, Twilio, and the tool that the developer works from, Claude Code.

*What does the plugin contain?*

Two things are included. One is Twilio's set of skills. The other is the Twilio docs MCP server, where MCP stands for Model Context Protocol.

*Who are Twilio Skills meant for, and what do they supply?*

They are meant for AI coding agents. What they supply is procedural knowledge, which the listing spells out as knowing which APIs to use, the order in which to use them, and the things to avoid.

*Does the plugin address user verification?*

According to the listing, it does. Verifying users with OTP, a one-time password, is among the tasks that the Twilio plugin is said to help with.

*Which registration processes does the listing mention?*

It mentions two. The plugin is presented as helping developers get through A2P 10DLC registration and toll-free registration. A2P 10DLC is short for application-to-person messaging over 10-digit long codes.